Seconds after a reviewer's approval was dismissed, a QA lead notices that the pull request still shows as passing. On another day, a finished pull request flips back to waiting. He asks whether the setup is broken.

Both are known timing limits of the hard gate (`gate.yml`) in Anthropic's pr-review-crew quickstart, which sets the check `review-crew / people` through your own GitHub App. Two gate runs for the same head, meaning the pull request's latest commit, can overlap, and whichever posts last sets the check. A few seconds pass between reading approvals and posting. In that window, a dismissed approval can still count until the next review event, or a waiting check can land after the result. In either case the next event sets the check right.